**What happens by default when Claude Fable 5.2 declines?**

*We're adopting `claude-fable-5-2` on the Claude API from TypeScript. If it turns a request down on policy grounds and I've configured nothing special, what do I get?*

You get a stopped request: the response carries `stop_reason: "refusal"` and no other model is tried. Refusal fallbacks are opt-in.

You opt in with the server-side `fallbacks` parameter, a beta feature sent through `client.beta.messages.create` with a beta value such as `server-side-fallback-2026-07-01`. On a policy decline, the API then re-runs the same request on the fallback model inside the same call. Including it by default in `claude-fable-5-2` code is recommended.

The Batches API rejects the parameter. It's unavailable on Amazon Bedrock, Vertex AI and Microsoft Foundry, and isn't listed for Claude Platform on AWS.